**Which groups show up with include_inherited?**

*Claude Rate Limits API, workspace list endpoint, `include_inherited=true`. I assumed groups we never customized would still be left out. Right?*

That holds only for the default, overrides-only response. When you call `/v1/organizations/workspaces/{workspace_id}/rate_limits` with `include_inherited=true`, `data` holds one entry per rate limit group that meets two conditions: the group applies to the workspace, and the organization has a value for it. Whether the workspace overrides anything in the group doesn't matter. A `batch` group with no workspace override, for example, still appears with its organization-level value.

For model groups, which are sets of models sharing limits, "applies" has a specific meaning: the workspace can access at least one model in the group. Access to all of them isn't required.